If Claude writes a URL itself and that URL shows up nowhere else in the conversation, Claude cannot retrieve it. To be fetchable, an address must have come earlier from a user message, from a client-side tool result, or from a previous web search or web fetch result. This URL validation rule is an exfiltration safeguard built into the web fetch tool on Claude Platform.